**Schema validation and caller values for custom tools**

Guaranteed schema validation on tool names and inputs is available for custom tools in the Claude beta Messages API through an optional boolean, `strict`, set to true. The same tool definition can list its permitted callers in an optional array with four possible values: three code execution versions (`"code_execution_20250825"`, `"code_execution_20260120"`, `"code_execution_20260521"`) and `"direct"`. That array is named `allowed_callers`.

```json
"strict": true,
"allowed_callers": ["code_execution_20260521"]
```